**I do organization admin with the `ant` CLI about once a week. How do I step out of the `admin` profile afterwards without losing its login?**

Assuming you have another profile, switch back to whichever was active before the admin sign-in. If that was `default`:

```bash
ant profile activate default
```

The `admin` profile keeps its credential on disk after the switch, which suits someone who needs it for the next session. When you stop needing it, revoke its tokens on the server and delete the credential:

```bash
ant auth logout --profile admin
```

The answer changes if `admin` is your only profile. In that case run `ant auth logout --all` so that it doesn't stay active. That command revokes the tokens on the server and removes every profile and credential.